**`data` and `next_page` in the List Skills response (Claude API)**

`data` and `next_page` are the two fields of the response from the Claude API's List Skills endpoint, `GET /v1/skills`. `data` is an array of Skill objects, the skills on the current page. `next_page` is either a string token for fetching the next page or `null`, which means no more results are available. A non-null token is passed to the `page` query parameter of the next request.